**Append-only alternatives to history edits in the Claude API**

Three Claude API mechanisms replace edits to a Claude Fable 5.1 history. Turn-scoped system messages carry per-turn reminders; they are in beta and require the header `mid-conversation-system-clear-at-2026-08-21`. A mid-conversation system message changes instructions or tools while `system` and `tools` stay as they were. Server-side compaction or context editing handles trimming. In the Python SDK, a turn-scoped reminder is appended after the user message:

```python
messages.append(
    {"role": "system", "content": "Keep status notes brief.", "clear_at": "next_user_message"}
)
```